A product director at a kitchenware brand gets a copy of Claude's analysis of a threatening letter about a package design. He reads that the claim looks thin and asks whether he can tell his team the matter is settled.

The answer is printed near the top of the memo. The triage template of the `/ip-legal:cease-desist` skill, in the ip-legal plugin of Anthropic's claude-for-legal repository, carries a banner headed "READ FOR TRIAGE, NOT OPINION." It states that the memo is an intake scan and options analysis, not a legal merit opinion, and that the assessment is a structured read to support counsel's decision on routing and response. Every cited statute, rule or case is flagged for SME (subject-matter expert) verification. In the banner's words, "every merit call is the counsel's, not this skill's."